iManage and NetDocuments are Claude's document management MCP connectors for legal work. iManage, a knowledge work platform, gives Claude permission-bound, auditable access to governed content, including matter history, documents and institutional knowledge, which eliminates the need for bulk exports or custom integrations. NetDocuments lets Claude search and retrieve documents from a NetDocuments repository and draft new ones based on a team's precedents, while respecting the organization's permissions and governance policies.